`raw/ctgov/<NCT>.json` is the file in which Anthropic's Clinical Trial Forecast skill saves each fetched registry record, named after the trial's NCT id. It follows the `trial_record` shape defined in `reference/schemas.json`. Its `fetched_at` value comes from this command, run right after the fetch:

```
date -u +%Y-%m-%dT%H:%M:%SZ
```

As an alternative, a sub-agent may save a fetched API v2 study object unchanged as the file's `"trial"` value, and the tools convert it.